**Q: Our engineering director wants to know whether people use the GitHub connector mostly in Claude Code or mostly in chat. Can the analytics API tell those apart?**

Yes. Every row from the Claude API's `GET /v1/organizations/analytics/connectors` endpoint (Claude Enterprise plan, API key with the `read:analytics` scope) splits usage by product. `chat_metrics.distinct_conversation_connector_used_count` is the number of distinct Claude.ai conversations in which the connector was used. `claude_code_metrics.distinct_session_connector_used_count` counts distinct Claude Code sessions, and `cowork_metrics.distinct_session_connector_used_count` counts distinct Cowork sessions.

Two cautions apply when you report these. In date-range mode (a request with `starting_date`), the counts are approximate, with typical error under 2%. They are also null on aggregated rows where a distinct count cannot be computed, so your code needs to handle null.